**Getting the summary string out of `response.content`**

After a `client.messages.create` call in the Claude API's Python SDK, a summarization function needs to return a plain string, while the response holds content blocks that each have a type. The summary is taken from the earliest block of type text. A generator filtered on `block.type == "text"` and passed to Python's `next()` does this in one line, for a single-document summary and a merged multi-chunk summary alike.

```python
return next(block.text for block in response.content if block.type == "text")
```